Walter keeps the books for a family-owned hardware supplier and still uses the copy of Outlook 2019 that the business bought outright years ago. He opens the Claude panel beside an invoice dispute and gets an empty white box.

The cause is likely his Outlook edition. Claude for Outlook does not support Outlook 2016 or 2019 in their perpetual or volume-licensed editions. Those editions can run add-ins in an older browser engine, and the Claude pane may stay blank there.

Walter has two ways forward. He can update to a current Microsoft 365 subscription version of Outlook, or he can use Outlook on the web. On Windows, both new Outlook and classic Outlook are supported with a Microsoft 365 subscription. Either way, his mailbox must be on Exchange Online through Microsoft 365, because mailboxes on Exchange on-premises are not supported.